`~/.claude/paste-cache/`, `~/.claude/uploads/`, and `~/.claude/session-env/` are Claude Code directories you can delete, with these losses:

* `~/.claude/paste-cache/`: the pasted text in recalled prompts.
* `~/.claude/uploads/`: attachments that past Remote Control sessions refer to by path.
* `~/.claude/session-env/`: the environment variables that hooks, the scripts Claude Code runs at specific points in a session, saved for each session through `CLAUDE_ENV_FILE`.